An Owner (Owner or Primary Owner) handles token cleanup for a removed install of a Claude Enterprise MCP tunnel. On the tunnel's page, the Owner looks up two kinds of token by name and revokes them: the install's own connect token and any setup token it got. A connect token shared with another install is the exception. Keep it until you replace it on that install, after the last removal step.